**Q: I'm new to administering Claude Tag. Where do I decide which parts of Slack a bundle of access covers, and what are my options?**

Go to `claude.ai/admin-settings/claude-tag` and open the **Channels** tab under **Claude's access**. A Claude Tag bundle applies at one of three levels, called scopes, and each scope has its own page there:

- The **Slack** page covers every connected Slack workspace and every channel in them.
- A workspace's page covers all the channels in that one workspace.
- A channel's page covers a single channel, which can be public or private.

Pick the scope that matches how widely Claude should have the access. Something every channel needs belongs on **Slack**, while something only one team's channel needs belongs on that channel's page.